A technical lead at a property management company is about to start connecting an AI model to the firm's maintenance ticket service. She sees a stack of guides and asks whether all of them must be read on day one.

They don't. The mcp-builder skill in Anthropic's anthropics/skills GitHub repository, a four-phase guide to building MCP (Model Context Protocol) servers that give LLMs tools for external services, says to load its resources as needed during development. Core MCP documentation comes first: the protocol sitemap at `https://modelcontextprotocol.io/sitemap.xml` and the MCP Best Practices guide. SDK documentation is loaded during Phase 1/2, which cover research and planning, then implementation. The language-specific implementation guides for Python and TypeScript are loaded during Phase 2. The Evaluation Guide waits until Phase 4, when evaluations are created.